**Sigstore, Syft, and Trivy in MCP server vetting**

Sigstore tooling, Syft, and Trivy are example tools for stronger, optional provenance checks on a local Model Context Protocol (MCP) server. Sigstore tooling, or your registry's attestation verification, lets you verify signatures and attestations instead of only noting that they exist. Syft or Trivy lets you generate your own SBOM (software bill of materials) from the artifact, so you need not trust the published one. Some registries and runtimes can also verify signatures at launch time, not only at install, which makes provenance a standing check.